To get a data-cleaning agent working quickly, a developer at an analytics startup took a general-purpose container image and ran everything in it as root. She expects that Anthropic will flag anything unsafe once the container is connected to Claude Managed Agents.

No such check happens. With self-hosted sandboxes (beta), where the agent's tools run on your infrastructure, Anthropic neither inspects nor verifies the sandbox image. A supply-chain compromise in the image can't be detected from Anthropic's side either. Image quality and runtime hardening are her job.

Three practices give her a starting point:

1. Drop the Linux capabilities that the sandbox doesn't need.
2. Run as a non-root user.
3. Make the root filesystem read-only.

She should make these changes in her own image and runtime configuration, since Anthropic's security boundary stops at the sandbox.